To decide how much access a request from Claude Code deserves, an internal service downloads Anthropic's published keys, verifies the signature on the JSON Web Token it was handed, and inspects the claims inside. The token arrives as an ordinary bearer credential. For example, a script Claude executes in a self-hosted environment can call the service with `curl -H "Authorization: Bearer $CLAUDE_CODE_SESSION_ACCESS_TOKEN"`. That variable, `CLAUDE_CODE_SESSION_ACCESS_TOKEN`, holds the session's signed token. Self-hosted environments are a public beta feature available on Team and Enterprise plans.